**When a long request runs out of time**

Grace audits large codebases with Claude, and her longest runs end in a `timeout_error`. She would prefer a stop that she can continue from.

In the beta Messages API, `server_timeout_minutes` (15 to 60, default 60) limits how long the server works on a request. A request still running at that point ends in a `timeout_error`. Enabling `resumption`, which pauses a turn at a limit, changes the ending to `stop_reason: "server_timeout"`.

```json
{
  "server_timeout_minutes": 45,
  "resumption": {"type": "enabled"}
}
```

Two exceptions remain: the request doesn't end with `server_timeout` if it has no new output or if the server cannot stop it cleanly. Grace should therefore keep her `timeout_error` handling. A client that enables `resumption` can set its own timeout to the same value, which is 45 minutes in her case.